The output of a language model such as Claude is a list of token IDs, the same format as its input. A token is a chunk of text with a numerical ID from the model's vocabulary. To become a readable reply, the list of IDs is decoded back into text, so tokens sit on both sides of an exchange with the model.